**A credential stored by mistake as an MCP tunnel setup token**

An API key or token stored by mistake as the setup token of a Claude Enterprise MCP tunnel stays valid. If it's a connect token that an install uses, replace the connect token instead of revoking it. For anything else, revoking cuts off its other uses, so check for those and then have it revoked. A setup token that belongs to another tunnel is on that tunnel's page. For research preview tunnels, this applies only on release 3.0.0 or later.